Fatima is building a status board that shows how fresh each of her company's Git-backed Plugin collections is. She labeled one timestamp column "last successful update", yet it moved forward on a day when an update failed.

The column comes from `last_sync_ended_at`, returned by List Plugin Marketplaces (`GET /v1/organizations/plugin_marketplaces`) in the Claude API for each plugin marketplace, the place Plugins live. This RFC 3339 timestamp records when the most recent synchronization attempt to finish ended, whatever its outcome. For a repository marketplace on which no synchronization has run yet, it holds the time the marketplace was created. For a marketplace not synchronized from a repository, it is null.

Fatima should rename the column and show `sync_status`, the outcome of the most recent synchronization, beside it. The Plugins API is limited to Claude Enterprise organizations and is unavailable where HIPAA readiness is enabled.